Does every stable section of a prompt need its own cache marker? In the Claude Messages API it does not have to. A developer can place just one `cache_control` breakpoint where the static content finishes, and the system works out for itself the longest prefix that a previous request stored in the cache. The Claude prompt caching mechanism behind this behavior is automatic prefix checking.